# Go-live checklist for an MCP server that serves Claude Managed Agents

Run through this list before agents start exchanging workload authorization grants at your OAuth token endpoint. A grant is a short-lived JWT, signed by Anthropic, that identifies an agent and its organization. The feature is in beta, and access is by request.

**Audience check**

- [ ] Our verifier compares `aud` with our authorization server's issuer URL. Anthropic copies that URL from our metadata exactly as it appears there and sends it as the only item in an array, such as `["https://auth.example.com"]`.

**Key handling**

- [ ] A scheduled job refreshes each stored customer issuer's key set, because Anthropic rotates the keys.
- [ ] A grant from a stored issuer with an unfamiliar `kid` also causes a refresh.

**Successful response**

- [ ] A token goes out only after all checks pass.
- [ ] It's a bearer token, and its audience is restricted to the `resource` value from the request.
- [ ] `expires_in` is never omitted, so Anthropic can renew in time.
- [ ] Refresh tokens are off for this flow. Renewal arrives as a newly signed grant.
- [ ] The body has this shape:

```json
{
  "access_token": "eyJhbGciOiJSUzI1NiIs...",
  "token_type": "Bearer",
  "expires_in": 300,
  "scope": "tickets:read"
}
```

**MCP server**

- [ ] It validates these access tokens the same way that it validates any other access token.

Two audiences appear in this list, and they differ: the grant's `aud` names our authorization server, while the access token's audience is the MCP server given in `resource`.